**Q: I built two agents with the Claude Agent SDK. One does web research and the other works on its own files. Both run fine, but neither can touch our other systems. Is that just the ceiling for these agents?**

No. An agent built with the Claude Agent SDK is confined to whatever its tools can reach. Your research agent can only search the internet, and your file-based agent can only interact with its own filesystem. That's a serious limit, because real-world agents often need databases, APIs and other specialized services.

The way past it is to connect MCP servers. MCP (Model Context Protocol) is an open-source standard for AI-tool integrations, and each server you add gives the agent tools for an external system. In the Python SDK, you pass the server definitions to `ClaudeAgentOptions` through the `mcp_servers` parameter.